Before looking at any signature, a verifier of Anthropic's beta Access Transparency log confirms that the checkpoint it received names the right log. Each organization's log has a fixed identifier, `axt.anthropic.com/<your organization UUID>`, and you build the expected value yourself. The checkpoint, a signed statement covering the log's entries, must begin with exactly those bytes. Any difference means the checkpoint is discarded ahead of all other processing. This exact comparison against line one is the origin line check.